When an iOS app built on the Zoom Video SDK performs a join, a start or a leave, each action should be explicit, and the actions should happen serially, one after another. Those two qualities, explicit and serial, are recommended for all three actions. The advice is one of three design guidance points on the "iOS Architecture Concept" page of the video-sdk skill in the partner-built Zoom plugin for Claude.